**Worked example: planning an orders dashboard**

Suppose a developer is building a Blazor Server app with three parts: a table of orders stored through EF Core, a dashboard panel with a gauge and a range selector, and a conversational assistant. The developer looks at DevExpress Blazor Components, a plugin in the Claude marketplace, and matches each part to a skill.

Before that, the developer notes the plugin's developer tier, which is Verified. That label means Anthropic has verified the identity of the developer who provides the plugin.

**Part one, the orders table.** The match is `devexpress-blazor-grid`, which builds and configures the DevExpress Blazor Grid (DxGrid). The listing calls DxGrid a full-featured data grid for Blazor Server, WebAssembly and Hybrid apps, so the app's Blazor Server model is among those named. The skill is used when binding tabular data, and EF Core appears among its named sources together with IEnumerable and IQueryable.

**Part two, the dashboard panel.** Dashboards with gauges and range selection are a stated use of `devexpress-blazor-gauges`. DxBarGauge and DxRangeSelector are two of the visualization components it generates and configures. DxSankey, DxSparkline and DxMap fall under the same skill if the panel grows.

**Part three, the assistant.** Conversational assistants are the territory of `devexpress-blazor-ai-chat`. It generates and configures DxAIChat, the AI-powered chat UI known as DevExpress Blazor AI Chat, and it covers integrating providers such as OpenAI, Azure OpenAI and Ollama.

The finished plan assigns three skills from one plugin to the three parts of the app.